**Briefing for Administrators: Claude Code 2.1.286**

Four entries in the changelog for version 2.1.286 of Claude Code, Anthropic's agentic coding tool, concern requests, installs, spending and example code.

**API retries.** A single limit now covers a whole model call when API requests fail and are retried. With the default retry settings, a failing call sends at most 14 requests. That figure is stated for the defaults only.

**Plugin installs.** Two restrictions were introduced. An npm source that is a git repository or a folder is refused, and a plugin's dependencies are installed only from registry packages. A plugin whose npm source is a git repository or a folder therefore does not install on this version.

**Claude Tag spend limits.** The changelog records that the spend limits page for Claude Tag, found in admin settings, gained an Add channel button. An administrator supplies a channel ID or a Slack link and can then set a limit on that channel. Any channel qualifies, including a private one.

**Example code and review output.** The `claude-api` skill includes examples for Managed Agents, and those examples were changed to create environments with limited networking. Separately, the browser link was removed from the output of both the `/ultrareview` slash command and `claude ultrareview` on the command line, so users of 2.1.286 no longer see it in either place.